**In which cases do I give up on the token?**

*Mapping Claude fallback credit errors to actions. Some say "retry without it" and I can't tell where I have a choice.*

Expiry leaves no choice. More than 5 minutes after the refusal, fallback credit (beta, header `fallback-credit-2026-07-01`) returns this, and the only fix is a retry without the token:

```text
fallback_credit_token: has expired; retry without it
```

Two other errors give you an alternative. If the retry's model isn't a permitted fallback model for the refusal, either switch to a permitted one or drop the token. If a field, a message or a beta differs from the refused request, either restore it or drop the token. Remember that a retry without the token runs and bills any server tools again.